**The report's latency column is a mean**

The latency column in an eval hill-climb report shows an average over tasks for each configuration of a Claude-powered app. A latency optimization compares configurations at a chosen percentile, and a mean does not provide that figure. The percentile has to be calculated separately from the per-task rows in `results.jsonl`, where each row carries the task's `latency_s`.